**Why a key on the remote host has no effect**

Placing a script-blocking key on the SSH host or inside the WSL distribution does nothing for Claude Desktop's HTML previews, and neither does delivering it through a `policyHelper` or Desktop's own policies, since Desktop ignores those places for it. The working options are server-managed settings, or a Claude Code MDM policy or managed settings file on the machine where Desktop itself runs; third-party provider setups take one of the latter two. These rules cover both `disableRemotePreviewScripts` and `disableBrowserExternalNavigation`.